When a Claude Code plugin ships with a bundled `.mcpb` MCP server that has settings of its own, those settings can be supplied during install so the server starts with no trip to `/plugin` → Configure. Each value names the server, then the key, as `<server>.<key>=<value>`. Version 2.1.285 of Claude Code (September 29, 2026) added this form, which is passed to `claude plugin install --config`.